**We onboarded a second company and I'd like to send its requests under a profile we already marked ZDR-eligible. Allowed?**

No. A zero data retention (ZDR) eligibility mark on a Claude user profile covers only the end customer you checked. Send that profile's ID on each request for that customer, and never reuse the profile for anyone else. The second company needs its own eligibility check and its own profile.

The mark is also a statement to Anthropic. It says that you established this customer's eligibility the way your terms require. If your terms require records, it also says that you hold them, and Anthropic might audit those records.